**Q: I keep the Claude Code sandbox turned on. What does `/ship` need from my setup in a terminal?**

With the sandbox on, the requirements for `/ship`, the command that can commit, push, and open a pull request for your change, depend on the code host:

| Host | Requirement in a terminal |
| :- | :- |
| GitHub | An HTTPS remote |
| GitLab, Bitbucket, Azure DevOps | Auto mode and an HTTPS remote |

Auto mode is the permission mode that lets Claude work unattended. On GitLab, Bitbucket, and Azure DevOps, an admin's locked domain list can also stop the push.

These rules cover the terminal only. In VS Code and the Desktop app, `/ship` skips its own commit and push when sandboxing is turned on.